**Does Anthropic sell a hosted shopping assistant that I can just switch on for my store?**

Claude for commerce is the thing you have probably heard about, but it is not a hosted service or a supported product. It is an open-source blueprint, published on GitHub as `anthropics/commerce-agents`, and it is meant as a reference implementation that you fork and adapt.

The blueprint covers two agents built on Claude. One is a shopping agent, which your customers talk to inside your app. The other is a merchant agent for the people who run the store. Those people can be your own operations staff or, if your business is a platform, the sellers on it. Code, setup instructions, and safety documentation are all in the repository.